`opened_at`, `expires_at` and `action` are three of the fields on an entry in `enforcement_actions`, the list of open restrictions and bans on a Claude Platform user profile:

```json
{
  "type": "restriction",
  "id": "enac_011CZkZEq4TnWb7xLfRgPm2v",
  "reason": "fraud_or_abuse",
  "action": null,
  "opened_at": "2026-10-02T19:30:00Z",
  "expires_at": null
}
```

`opened_at` gives the time Anthropic opened the action. `expires_at` gives the time it ends by itself, and `null` there means it has no end date. `action` describes what the end customer can do to clear it and is always `null`.